**`compact_20260112` on a message thread: allowed form and exception**

`compact_20260112` is the edit for compaction at a token threshold on the Claude Messages API. A message thread (beta header `message-threads-2026-08-12`), which keeps a conversation on the server between requests, can send this edit, but in just one allowed form, described on the docs page Compaction at a token threshold. Async tools add an exception. If an async tool call is still running at a `compaction` block, the thread has to be set aside, and requests carry the full conversation without the `thread` field for a time.